**It's called "Bash" sandboxing, so I take it PowerShell commands and background jobs in Claude Code slip through? What about subagents?**

The name is narrower than the coverage. Claude acts through tools, three of which run shell commands, and Claude Code's sandbox covers all three:

- **Bash** runs shell commands such as builds and tests.
- **PowerShell** runs PowerShell commands, if you turn on the PowerShell tool.
- **Monitor** runs a command in the background and streams its output to Claude.

Any program started by a Bash, PowerShell, or Monitor command runs in the sandbox as well. Subagents use the same sandbox. Some commands still run outside it, such as ones you exclude.